**Setting up the browser toolset's download directory**

The download directory is where files downloaded by Claude's browser are kept, named by `download_dir` (TypeScript: `downloadDir`) in the file policy of the beta browser toolset in Anthropic's Python and TypeScript SDKs. Create it yourself with mode `0700`, and mount it `noexec,nosuid,nodev`. Other tools that Claude can call, such as a shell or a file tool, should have no access to it. Don't read a downloaded file into the conversation, or run it, until a person decides to.